Car dealerships use a sales email assistant that feeds Claude long vehicle histories. Its developer wrote a small cleanup step that copies each request, deletes the part saying which dealership pays, and measures the copy's length. The step is one more thing to maintain.

It can be deleted. The part being stripped is `billing_policy`, the field of Linked billing, a beta Claude Platform OAuth feature through which customers pay for an app's Claude usage from their own Claude organization. Linked billing doesn't require removing this field before counting tokens. The assistant can send `billing_policy` to `/v1/messages/count_tokens` untouched, and the endpoint ignores it. One thing must travel with the field: the beta header `user-profiles-billing-2026-10-01`, which is what makes the endpoint accept it. During the beta, endpoints, parameters and behavior can change.